**Getting Claude to use your own tools from Slack**

A request like pulling this afternoon's meetings from your calendar and drafting a prep note for each is a personal task that draws on your own tools. In Slack, send that kind of request in a direct message between just you and Claude. There the work runs on your personal claude.ai account with your connectors, rather than on your organization's account. Claude Tag, which is Claude working in a Slack workspace, handles one-to-one DMs this way.